A platform engineer, Sofia, writes the onboarding script that installs her team's Claude Code plugins on new laptops. New hires see a successful install, then discover that a plugin still lacks the values it expects them to supply. She has been keeping a hand-made list of which plugins need follow-up.

The JSON result of the install command can replace that list. Claude Code 2.1.323 (November 12, 2026) added `unsetOptionCount` to the result of `claude plugin install --json`. The field reports how many of the plugin's `userConfig` options, its user-set configuration values, are not yet set.

Sofia adds `--json` to each install in the script and reads `unsetOptionCount` from the result. When the number is above zero, the script tells the new hire that this plugin has options left to set.